To compare effort levels on the same task in Claude Managed Agents, a developer can start several sessions from one agent and give each its own level. The agent stays untouched. Asking for a level that the model doesn't support fails with status 400, and overriding the model without naming a level yields that model's default. The setting is `effort`, written inside the `model` object of `agent_with_overrides`, as in this Python SDK loop. Add `inference_geo` beside it to keep a geo pin.

```python
for level in levels_to_try:
    client.beta.sessions.create(
        agent={
            "type": "agent_with_overrides",
            "id": agent.id,
            "model": {"id": "claude-opus-5-6", "effort": level},
        },
        environment_id=environment_id,
    )
```